**Q: My Claude widget's data seems to lag, especially overnight. I thought Home Screen widgets were live. Is something wrong?**

Probably not, because these widgets don't refresh continuously. For custom widgets made with Claude for iOS (beta on the Pro, Max, and Ultra plans), iOS is what decides when a widget loads new data. If it's a widget you look at often, expect fresh data every 15 to 60 minutes. At certain times of day the gap may be longer, and night is one of them, so a slower refresh overnight is within normal behavior.